Imagine a prompt for a Claude app that quotes the narration phrase it wants the model to use. Counting that phrase across transcripts picks up the prompt's own copies along with any genuine uses, so an instruction that was never followed can look active. The fix is to subtract the prompt's occurrences of each marker from the total. This subtraction is part of the engagement census, the pre-trimming count of how often each instruction's demanded artifact shows up in transcripts.